`chief_of_staff_agent` is an example in the anthropics/claude-cookbooks repository, located at `claude_agent_sdk/chief_of_staff_agent`. It is more elaborate than the Chief of Staff breakout in Anthropic's agent-sdk-workshop: it includes financial modeling sub-agents and compliance checks. The workshop recommends it as worth studying after the workshop is finished. Its address is https://github.com/anthropics/claude-cookbooks/tree/main/claude_agent_sdk/chief_of_staff_agent.